**The /create-topic, /create-content and /translate-content commands**

`/create-topic`, `/create-content` and `/translate-content` are three slash commands in the SearchFit SEO plugin for Claude Code. The plugin's marketplace listing presents the first two together, as the way to research topics and generate articles optimized for SEO (search engine optimization). The third, `/translate-content`, is for multilingual localization.

```
/create-topic
/create-content
/translate-content
```